**Q: Need a count of in-flight workflow runs per session. Which events bracket a run?**

**A:** Use `workflow_run.created` and `workflow_run.status_ended`. Claude Managed Agents (beta) calls a workflow run "open" for the whole span between those two events, and switching between running and idle (paused) inside that span doesn't change it. So `workflow_run.status_idle` should leave your count untouched. A session can have several runs open at once, so key them by ID. In Python, with events parsed as JSON dictionaries:

```python
open_runs = set()

def track(event):
    if event["type"] == "workflow_run.created":
        open_runs.add(event["workflow_run_id"])
    elif event["type"] == "workflow_run.status_ended":
        open_runs.discard(event["workflow_run_id"])
```

The size of `open_runs` is then your in-flight count, paused runs included.